The 50% Claude Fable allowance is a share of the existing weekly usage limit, not an addition to it. It applies to Fable 5.2, Fable 5.1, and Fable 5 on Max plans, Ultra plans, premium Team seats, and premium seats on seat-based Enterprise plans. Other Claude models draw from the same usage limits, so Fable use and non-Fable use together can never go above the weekly limit. The usage settings let a subscriber track both kinds of use.